# Skills in Claude Code: What They Are and Why They Exist

A skill in Claude Code is a file named `SKILL.md` that contains instructions. Once the file exists, Claude adds it to its toolkit. There are two ways for a skill to run: Claude uses it when it is relevant to the work at hand, or you call it yourself by typing a slash and its name, as in `/skill-name`.

Two situations call for writing one. The first is repetition, when you notice that you keep pasting the same instructions, checklist or multi-step procedure into the chat. The second is drift in CLAUDE.md, when a section has turned from a fact into a procedure. Moving that material into a skill changes its cost. A skill's body loads only when the skill is used, unlike CLAUDE.md content, so long reference material costs almost nothing until you need it.

The format is not private to Claude Code. Skills follow Agent Skills (agentskills.io), an open standard that works across multiple AI tools. On top of the standard, Claude Code adds features such as invocation control, subagent execution and dynamic context injection.

Some skills ship with Claude Code. These bundled skills include `/doctor`, `/code-review`, `/batch`, `/debug`, `/loop` and `/claude-api`. You start one by typing `/` and the skill name, and Claude invokes some of them automatically when they are relevant. A bundled skill is prompt-based: it hands Claude detailed instructions and lets Claude orchestrate the work with its tools. Most built-in commands work differently and execute fixed logic directly.